**Q: I thought you could send coordinates to the National Weather Service and get a forecast back in one call. Why does the Kotlin MCP weather server take longer steps, and what is "No forecast URL available"?**

In the Model Context Protocol (MCP) Kotlin weather tutorial, the `HttpClient.getForecast(latitude, longitude)` helper makes two requests. The first gets `/points/$latitude,$longitude` from the National Weather Service API (`https://api.weather.gov`) and reads a forecast URL from `properties.forecast`. The second gets that URL and reads the forecast `periods`.

```kotlin
val points = this.get("/points/$latitude,$longitude").body<PointsResponse>()
val forecastUrl = points.properties.forecast ?: error("No forecast URL available")
val forecast = this.get(forecastUrl).body<ForecastResponse>()
```

The message you mention means that `properties.forecast` was null after the first request, so the helper failed before making the second. On success, each entry of `forecast.properties.periods` becomes one string. Only US locations are supported.